**A coworker can pick a Claude model that I can't, and she seems to get more usage than me. We're both on Claude for Government. What controls that?**

Your seat tier controls both. In Claude for Government, the seat tier determines how much Claude usage you get and which Claude models you are allowed to use, so comparing tiers is the first thing to do. You can find yours in the Seat tier field on the Account tab, and the Usage tab shows the allowance that comes with it.

You can't change the tier on the Account tab, which is read-only. If you think yours is wrong, ask your organization's owner, who manages the organization's users, seats, and settings.